Mei produces online training events for a trade association. After a large Zoom webinar, she asks the association's developer for a QoS summary of the participants. The developer has seen a path for meetings and wonders whether webinars have their own.

They do. The QSS reference in the partner-built Zoom plugin for Claude, kept in anthropics/knowledge-work-plugins, lists a separate Zoom QSS API operation described as "List webinar participants QoS Summary":

```
GET /metrics/webinars/{webinarId}/participants/qos_summary
```

The path takes a `{webinarId}` and follows the base URL `https://api.zoom.us/v2`. Its operation ID is `dashboardWebinarParticipantsQOSSummary`. It is one of the two operations under the Dashboards tag, which groups it with the meeting participants operation, so Mei's developer should look there when browsing the reference. Exact scopes are on the Zoom API Hub page for the operation.